**Q: New here. Claude shows Docs, Slides, and Design as templates. How do I pick, and can the results match our brand?**

Pick by what you want the artifact (the work Claude opens beside your chat) to be:

- **Docs** suits a living document that you, Claude, and your team write in real time.
- **Slides** builds a presentation from notes, reports, or work already in your chat. You can edit any slide and present without leaving Claude.
- **Design** covers visuals, mockups, prototypes, one-pagers, and landing pages.

For branding, designs and decks can use a design system, which lets new work pick up your colors, fonts, and components. All three templates are on every plan; on Enterprise they turn on by default on October 15, 2026, and owners can enable them earlier.